**Building a status table for all EFS customers**

Suppose a platform wants a table showing the Enterprise Frontier Safeguards (EFS) status of 40 customers. Listing their Claude Platform user profiles won't fill it, because list results carry no EFS status. The value there is `null`, which Python and Rust show as `None`, Ruby as `nil`, and Java as `Optional.empty()`. The platform has to call `GET /v1/user_profiles/{id}` for each of the 40 profiles and read the status from `programs.efs`, which C# and Go name `Programs.Efs`.